An organization's instructions and reference files get the usual data handling when they are packaged to teach Claude a task on a Team or Enterprise plan. By default Anthropic doesn't train on them. Visibility extends only as far as they are shared, plus admin routes like the data export that the Primary Owner can run. These packages are Claude skills, and their contents follow the rules for everything else that staff give Claude.